Five ad platforms share the same pair of actions in the Windsor.ai plugin for Claude: pausing or enabling, and setting budgets. The platforms are ChatGPT Ads, Amazon Ads, Microsoft Ads, TikTok Ads and LinkedIn Ads. Of the five, LinkedIn Ads is the one for which the plugin's Claude marketplace listing adds more, namely targeting, schedules and ads made from posts that already exist.